Predictable spend on consumption pricing is the goal of a lightweight Claude Enterprise setup that, according to Anthropic, needs only one admin and can be switched on the same day. The admin sets model defaults, gains visibility into spend for each teammate, gets cost answers in natural language from Analytics Chat, and draws usage and cost reporting from the Analytics API. Anthropic presents this setup in its on-demand webinar, "Scaling Claude with Cost Controls."